**Q: Sometimes Claude shows me a code snippet halfway through a Cowork task. Do those mid-task messages get logged in OpenTelemetry?**

Sometimes. Claude can send a message like that by calling a message tool, a tool for writing to the user. If model response text is captured under your content capture settings, Cowork logs the message as its own `assistant_response` event. The text is in `response`, and the event's `tool_use_id` equals the one on the `tool_result` event for that call, so you can join the two. If response text isn't captured, the message gets no model response event at all. This separate event requires Claude Desktop 18.19841.0 or later, and monitoring is limited to Team and Enterprise plans.